**Q: I asked for variants on the hole pattern, and the claude-for-manufacturing plugin produced none. Where in the output would I find out why?**

One place to look is `requested_not_driving`, inside the `parametric_check` object of the variant manifest that `design-space-explore` emits. The contract in Anthropic's claude-for-manufacturing plugin calls it the field that matters in that check. It lists parameters that the engineer wanted to vary but that are not actually driving dimensions in the model.

Variants on such a parameter could not be generated, and the manifest has to say which ones rather than silently producing fewer rows. In the contract's example, `hole_pattern` is the parameter that was requested but is not driving:

```yaml
parametric_check:
  ran: true
  driving_parameters: ["wall_thickness", "rib_count", "fillet_radius"]
  requested_not_driving: ["hole_pattern"]
  external_references_present: true
```